Before writing an importer, a developer at a farm-equipment dealership network needs to know which columns to create for records about the websites configured for Claude in Slack.

Claude Tag's `ccr_agent_proxy_rule_created` and `ccr_agent_proxy_rule_updated` events in the Activity Feed describe a domain entry with these fields:

- `hosts`: the hosts of the entry.
- `ports` and `methods`: empty if the entry matches all of them.
- `hosts_truncated` and `ports_truncated`: `true` when a long list was cut.
- `path_pattern_count`: how many path patterns the entry has.
- `action`: `allow`, `deny` or `require_approval`.

A `rule_id` column links events for the same entry. No column is needed for path text, which rule events never hold. For organizations that use, or couldn't be checked for, a customer-managed encryption key, fields such as `hosts` and `methods` arrive empty. The Claude Tag API is in beta, for Claude Enterprise only.